**Q: I'm new to the litigation-legal plugin. What do I need on hand for the conflicts part of `/matter-intake`?**

The conflicts check in the `/matter-intake` skill from claude-for-legal records a status, chosen from `cleared | pending | not-run | waived`. It also records a method from `corporate-legal | outside-counsel | system-check | informal | other`, which must match what your practice profile (the plugin's `CLAUDE.md`) declares. You supply who cleared it (a name, team or firm), the cleared date as YYYY-MM-DD, and notes on anything that was flagged but cleared. Finally, you list the names and entities checked against: the counterparty, known affiliates, adverse counsel if known, and key witnesses. A thin list is fine, but "no" is not.